# Group mappings in Claude for Government: an overview

An organization owner in Claude for Government can let directory groups decide what access each member receives. The tool for this is the **Group mappings** page in the organization admin portal. After the tenant has a SCIM connection for automatic directory provisioning, the directory's groups show up on that page, and each can be mapped to two things:

- A **seat tier**, which is a named level of access. It determines which Claude models and usage limits a user gets.
- A **role**, which controls whether a user can access the admin portal.

The scope of the page has two sides. The list of groups covers every group synced to the tenant, so an owner chooses from all of them. A mapping that the owner adds, however, applies only to members of that owner's organization.

Two related settings live at the tenant level, on the tenant portal's **Identity and access** page. The SCIM connection itself, made up of a base URL and a secret token, is set up once for the whole tenant under **SCIM provisioning**. Deciding which organization a directory group belongs to is handled under **Provisioning rules**. Neither is configured on an organization's Group mappings page.

Mappings take effect through **reconciliation**, the pass that applies each push from the identity provider to the user list. Adding or removing a mapping also starts a full reconciliation, so existing users are re-evaluated without waiting for the identity provider's next sync. In a very large directory that full pass can take hours, so a new mapping may not be reflected for every member right away.